Funding comes before traffic when a staff organization for Claude was created in the portal: without credits or a contract of its own, it can't send requests. If your company relies on US-only inference, also look at each workspace in it and verify the setting ahead of the first request. These two checks apply to a portal-created internal organization for the Enterprise Frontier Safeguards (EFS) beta.